Per-message `effort`, a beta that sets effort in a system message's `output_config`, has access rules that vary by platform. The Claude API and Google Cloud Vertex AI open it to any organization that sends the `mid-conversation-output-config-2026-07-01` header. Claude Platform on AWS offers it without the Mythos models. Microsoft Foundry covers all of the feature's models, but Claude Opus 5.6 and the Fable and Mythos models have it on Hosted on Anthropic deployments only.